**Run as task in the MCP Inspector (legacy era)**

**Run as task** is an option for running a tool in the MCP Inspector on a legacy-era connection, that is, MCP before the 2026-07-28 revision. With it enabled, the tool run is listed in the **Tasks** tab. Four methods are involved: `tasks/list` populates the tab, `tasks/get` polls the task, `tasks/result` fetches the completed payload and is a blocking call, and `tasks/cancel` is sent when you click **Cancel**.